Every prompt tweak at a dog-walking app ends in the same debate. The developer's Python evaluation script calls the Claude API, records whether each predicted intent was correct and returns token usage for working out cost. One person calls the latest accuracy figure great, and another calls it mediocre.

The script supplies the values needed to measure accuracy and cost per classification, but it does not say what a good result is. A proper evaluation also requires clearly established thresholds and benchmarks. Examples are 95 percent accuracy out of 100 tests, and a 50 percent average reduction in cost per classification across 100 tests compared with the current routing method.

Once the team fixes its thresholds, it can judge at scale and on impartial evidence which routing method is best for the app, and which changes might be needed to better meet its requirements.